Kwame runs marketing operations and has just stored a key for an analytics service so Claude can use it in #campaigns. He wonders whether he must also ask someone to let Claude reach that service's address, and whether he can open up a second website while he is at it.

Kwame is a Claude Tag channel manager, the Enterprise plan role for setting up Claude in assigned Slack channels. When a channel manager adds a credential to the channel's access bundle, Claude also allows the host that credential uses, so the analytics service needs no separate request.

The second website is different. Channel managers can't change the bundle's domains or rules in any other way. Domain entries in bundles can be edited by a Claude Tag admin, a member holding the **Claude Tag Admin** permission, so Kwame takes that request there.